**Troubleshooting: the `ant` CLI uses the wrong credential with Claude Models on Google Cloud (Anthropic managed)**

*Symptom.* You configured the `ant` command-line tool with Google Cloud settings, but it either uses a different credential or stops with an error.

*Likely cause.* Another credential setting is still present. The CLI can use it in place of the Google Cloud settings. Check that none of the following is set:

- An API key
- An authentication token
- A configuration profile named by `--profile` or `ANTHROPIC_PROFILE`
- Any of Anthropic's federation variables: `ANTHROPIC_FEDERATION_RULE_ID`, `ANTHROPIC_ORGANIZATION_ID`, `ANTHROPIC_SERVICE_ACCOUNT_ID`, `ANTHROPIC_IDENTITY_TOKEN`, or `ANTHROPIC_IDENTITY_TOKEN_FILE`

*Reading the output.* When several credentials are set, the CLI prints a note that names the one it uses, so look for that line first. An outright stop has causes such as an incomplete set of federation variables or a profile that doesn't exist.

*Related check.* Leave `ANTHROPIC_WORKSPACE_ID` and the `--workspace-id` flag unset too. The CLI still sends that value as an `anthropic-workspace-id` header, which requests to this offering must not carry. Choose the workspace with `--google-cloud-workspace-id` or `ANTHROPIC_GOOGLE_CLOUD_WORKSPACE_ID`.

*What won't help.* For this offering, `ant` always takes its token from Application Default Credentials (ADC). It has no token provider, credentials object, or skip-authentication setting to fall back on. Nor does it send these requests to `--base-url` or `ANTHROPIC_BASE_URL`. After the cleanup, verify the one token source it does use:

```bash
gcloud auth application-default print-access-token
```